Bankers notice when deal values are missing from a company profile, according to S&P Global's tear-sheet skill in anthropics/financial-services. Its Investment Banking / M&A reference therefore requires every transaction value retrieved by the M&A tools to reach the finished document. Hiding a known figure counts as a violation of data integrity, and a deal may be marked "Undisclosed" solely when no value came back for it. This is the hard rule of the tear sheet's M&A Activity section.